**`"failed"` MCP status: connection strings and networks (Claude Agent SDK)**

The `"failed"` status that the Claude Agent SDK reports for an MCP (Model Context Protocol) server can come from an invalid connection string or from network issues. For a database server, verify the format of the connection string and confirm that the database is accessible. For a remote server reached over HTTP or SSE, check that its URL is reachable and that any firewalls allow the connection.